A brief, a score and an outbound play for every account are waiting in Claude each morning for a rep who handles upwards of a hundred accounts at once. They come from a prospecting skill scheduled to run overnight across his whole book, observing each account's current state: existing contacts, present use of Claude, and relevant signals. The rep, Anthropic's John Albert, credited this skill on August 7, 2026 with letting him cover all those accounts.